**Lots of sessions are coming back with `runner_reported_failure`**

*The `spawn-runner` hook exits cleanly and runners come up, so which log should I be reading?*

Read the previous runner's log. In Claude Code self-hosted environments (public beta, Team and Enterprise plans), `CLAUDE_RUNNER_SPAWN_REASON` tells the hook why a runner was requested. The value `runner_reported_failure` means that the previous runner, the process that executes sessions on your infrastructure, reported that the session failed on it. A failure during checkout of the repository is one example.

Since you see it on many sessions, also check the image and the repository setup. The value reflects only the last cause Anthropic recorded for each session, and the orchestrator needs Claude Code v2.1.318 or later to pass it to the hook.